**After an auto mode denial for changed input, Claude retries the call. Does my PreToolUse hook run on the retry, and can it rewrite again?**

It runs, but its rewrite is discarded. This concerns Claude Code's auto mode after a denial reading "a hook changed this call's input after auto mode reviewed it". When Claude's next response repeats the changed input exactly, your `PreToolUse` hook fires as usual and keeps two powers: it can deny the call, or it can route the call to the permission prompt.

What it loses on that repeat is the ability to modify the input. Claude Code drops any `updatedInput` the hook returns, so the call that executes is the one the server reviewed.